# Walkthrough: a small probe script for Claude API responses

This script uses the synchronous client of the Anthropic Python SDK to examine a response from two angles: first as a parsed object, then as lines of HTTP body.

**Part 1: header, message, and one field.** Calling through `.with_raw_response`, a property found on resources and on the client, returns the HTTP response. Its `.parse()` method yields the object that `messages.create()` would have returned.

```python
from anthropic import Anthropic

client = Anthropic()

response = client.messages.with_raw_response.create(
    max_tokens=1024,
    messages=[{"role": "user", "content": "Hello, Claude"}],
    model="claude-opus-5-6",
)
print(response.headers.get("request-id"))
message = response.parse()

if message.stop_sequence is None:
    if "stop_sequence" not in message.model_fields_set:
        print("missing")
    else:
        print("null")
```

The inner test is needed because `None` alone can't say what happened. A documented field is `None` whether the API sent `null` or omitted it. Absence from `model_fields_set` means the field was omitted, and presence means it was null.

**Part 2: the body, line by line.** A second request goes through `.with_streaming_response`, which lets the script stream the body itself.

```python
with client.messages.with_streaming_response.create(
    max_tokens=1024,
    messages=[{"role": "user", "content": "Hello, Claude"}],
    model="claude-opus-5-6",
) as response:
    print(response.headers.get("request-id"))
    for line in response.iter_lines():
        print(line)
```

The `with` statement is mandatory here, because it ensures the response is reliably closed. Swap `.iter_lines()` for `.iter_bytes()` or `.iter_text()` to receive the pieces as bytes or text. To run Part 2 on the async client, change `with` to `async with` and `for` to `async for`.